**Question:** I've avoided MCP tools that return PDFs because Claude Code used to fill the conversation with a wall of base64. Does that still happen?

**Answer:** That behavior changed in Claude Code 2.1.69 (March 5, 2026). After that release, MCP (Model Context Protocol) tools that returned PDFs, Office documents or audio had their decoded bytes saved to disk with the correct file extension, and the raw base64 was no longer dumped into the conversation context.

The WebFetch tool got a related change in the same version: it began saving binary responses alongside its summary. If you still see base64 from those content types, run `claude --version` to check whether you're below 2.1.69.